Picture an agent on Claude Opus 4.8 that reasons, calls tools and coordinates subagents with the effort parameter, which trades token spend for intelligence, set to `max` or `xhigh`. All of that activity needs space, and the setting that provides it is the max output token budget. Make it generous when running at either of those effort levels: try 64k tokens first, then adjust from that value.